**First time linking a cloud account. Verification came back with "Couldn't verify access" seconds after I finished the setup. Support ticket now?**

Hold off on the ticket. Your cloud can take about a minute to apply the setup, so a check made within seconds may simply be too early. Wait a minute, and then click **Try again** in Anthropic's Verification Portal.

If verification still fails, read the likely causes that the portal lists under the message and work through them. **Back to instructions** brings up the setup again, so you can compare it with what you ran. When none of the listed causes fits, AWS and Microsoft Azure each have one more check: a resource control policy on AWS, and a Reader role assigned another way on Azure.